**Flashcards: operating Claude Platform, November 2026**

**Front:** What did self-hosted Claude Managed Agents, launched November 12, 2026, let an organization run?
**Back:** The entire Managed Agents service on its own infrastructure, which is more than self-hosted sandboxes alone. Agents, sessions, and session history were stored on that infrastructure.

**Front:** In that setup, where did model requests go?
**Back:** From the server to a provider selected by the organization. Anthropic was the default.

**Front:** How was access to self-hosted Claude Managed Agents requested at launch?
**Back:** By contacting the organization's Anthropic account team.

**Front:** Which event did organization webhooks (beta) start sending on November 16, 2026 when a key management service keeps refusing a customer-managed encryption key?
**Back:** `external_key.failed`. Its counterpart, `external_key.recovered`, was sent once the key worked again.

**Front:** After November 13, 2026, whose account-level activities did the Compliance API Activity Feed record?
**Back:** Only those of members with an email address on a domain verified by the parent organization.

**Front:** Give examples of activities that belong to a member's account.
**Back:** Account deletions, sign-outs, and sign-ins through an email link or social login.

**Front:** Did the November 13 change alter SSO sign-in recording or remove old entries?
**Back:** Neither. SSO sign-ins were recorded as before, and activities recorded ahead of the change remained in the feed.

**Front:** How could an organization record account activities again for members on an unverified domain, and what needed checking?
**Back:** It could verify that domain, after looking into how domain verification can affect SSO.